**What is the MetaVrx UI Set, and can the Meta VR plugin for Claude help me use it?**

The MetaVrx UI Set is a Jetpack Compose component library and design system. The Meta VR plugin in the Claude marketplace has a skill devoted to it, `hz-metavrx-ui-set`, which builds app UI for Meta VR and Horizon OS using that library. Among the topics that the plugin's listing gives for the skill are `UiSetTheme`, buttons, cards, controls, dialogs, dropdowns and inputs. A developer assembling dialogs and dropdowns for a Horizon OS app in Jetpack Compose would find those components within the skill's scope.